`{{DATA}}` is the placeholder for competitor data in Anthropic's market-intelligence prompt, which demonstrates constraining Claude with examples (showing a sample of the desired output). It sits in its own `<data>` tag, apart from the sample, which has a separate lead-in line. The request comes last. Here `...` stands for the sample's fields:

```text
<data>
{{DATA}}
</data>

Output following this example format:

<competitor>
  ...
</competitor>

Now, analyze AcmeGiant and AcmeDataCo using this format.
```